**I've run plenty of experiments, so I'm curious: does the user-research skill in Anthropic's Design plugin avoid naming a fixed participant count for A/B tests? That's what I'd expect.**

Your expectation holds. In the user-research skill of the Design plugin, in Anthropic's knowledge-work-plugins repository, the sample size entry for A/B testing reads "Statistical significance" where the other methods show a number. The size of the sample is set by what statistical significance requires. The other five methods all have figures: 5-8 for user interviews and usability testing, 100+ for surveys, 15-30 for card sorting and 10-15 for diary studies. The skill lists A/B testing as best for comparing specific design choices and gives it a time of 1-4 weeks.